A sales operations analyst named Tomás needs figures from a vendor dashboard that sits behind a sign-in. He has been planning to write a scraping script and is stuck on how to get it past the login screen, even though he is signed in to that dashboard in Chrome all day.

Claude Code's Chrome integration, which works through the Claude in Chrome browser extension, removes that obstacle. Claude shares the browser's login state, so it can access any site Tomás is already signed into. It opens new tabs for its browser tasks. With a direct Anthropic plan (Pro, Max, Ultra, Team, or Enterprise) and a `/login` sign-in, he runs `claude --chrome` and describes the data he wants. If Claude does meet a login page or CAPTCHA, it pauses and asks him to handle it manually.